A systems administrator is testing a skill on a machine with no display, so no browser window can open. He still wants to review the outputs and leave comments for the next round.

The skill-creator skill in Anthropic's claude-plugins-official repository covers Cowork and headless environments. If `webbrowser.open()` is not available or the environment has no display, the viewer script `eval-viewer/generate_review.py` is run with `--static <output_path>`. It then writes a standalone HTML file instead of starting a server.

Feedback travels differently in this mode. When the administrator clicks "Submit All Reviews", his comments download as a `feedback.json` file. After the download, that file has to be copied into the workspace directory, the folder holding the test results, for the next iteration to pick it up.